**Q: I'm writing a typed client and haven't called this one yet. What's the top-level response shape when listing a federation rule's workspaces?**

The Claude API's List Federation Rule Workspaces endpoint (`GET /v1/organizations/federation_rules/{federation_rule_id}/workspaces`) responds with two fields. `data` is an array of `BetaFederationRuleWorkspace` objects, describing the workspaces where the rule is explicitly enabled. `next_page` has the type string or null and is defined as an opaque cursor for the following page. Model it as nullable, but expect `null` every time, because this endpoint delivers all enablements in one response and has no second page to point to.